**We still have a years-old key that spans all our organizations. Can I count on it to remove new-experience projects anywhere via the Claude Compliance API?**

Probably, though it is not guaranteed. Most older keys that work across all organizations can delete projects in the new projects experience in any organization under your parent organization, but not every one of them can. Keys created at admin.claude.com have that parent-wide reach too.

Reach alone does not ensure success. An organization's compliance settings can still refuse the delete with a 403 `permission_error`, identified by `organization_requires_own_api_key` or `organization_compliance_restricted` in `error.details.error_code`. With the first code, you need a Compliance Access Key covering only the project's organization, however broad your other key is.